A support team lead trying out Anthropic's single-agent-loop-kit is reading replies from the sample help desk of Tamberwick Home, a made-up company. She wonders how long an answer about a faulty device is supposed to be, and whether raw log text belongs in it.

The prompt for the device diagnostics specialist, `examples/support-desk/app/prompts/diagnostics.md`, sets both rules. After looking up each error code, the agent is to report three things: the code, what it means, and the fix. The prompt ends, "Keep it to five sentences and do not paste log lines." A six-sentence reply, or one that reproduces a line from the device log, departs from those instructions. The specialist is one of six subagents behind a router in `app/`, the "before" system that is kept with its gaps for auditing, so the README says not to copy it as a starting point.